A commercial print shop's ordering assistant prepares large catalog files for press, a step that ties up the conversation for minutes. The developer tested a fix on the Claude API with Claude Mythos 5.1, and production will run on Claude Platform on AWS.

The fix is async tools on the Messages API, which let the application answer the slow call at once with `status: "running"` and send the prepared-file result later. The test model can't carry over, because no Claude Mythos model supports async tools on Claude Platform on AWS.

The models that do are Claude Fable 5.2, Claude Fable 5.1, Claude Fable 5, Claude Opus 5.6, Claude Opus 5.5, Claude Opus 5, Claude Opus 4.8, Claude Sonnet 5.6, Claude Sonnet 5.5, Claude Sonnet 5, and Claude Haiku 5.5. All eleven also support async tools on the Claude API, so the developer can retest there with one of them before deploying.